**Q: I keep personal preferences in `~/.claude/CLAUDE.md`. I assumed a project's `CLAUDE.md` simply overrides it when they disagree. Is that how Claude Code handles it?**

No override is guaranteed. `~/.claude/CLAUDE.md` is your global instruction file, and Claude Code loads it at session start in every project on the machine, alongside the project's own `CLAUDE.md`. Both are in context together, and if they conflict, Claude may follow either one. For that reason, limit the global file to preferences that apply everywhere: response style, commit format and personal conventions. Instructions that belong to one repository, such as its conventions, common commands and architecture, go in that project's `CLAUDE.md`.